`profile`, set as an argument in the Anthropic Terraform provider block, is the only thing that stops an exported `ANTHROPIC_API_KEY` or `ANTHROPIC_AUTH_TOKEN` from winning over a profile on the Claude API. With it, the block always uses the named profile and disregards every other credential in the environment. Without it, a variable that's set takes over and the provider prints no warning, so remove the variable from the job or shell:

```bash
unset ANTHROPIC_API_KEY ANTHROPIC_AUTH_TOKEN
```